A multi-round proof attempt run by fresh sub-agents needs a record that survives unchanged from the first round to the final write-up. In `/math-proof:siege`, a Claude Code skill from the math-proof plugin, the running summary gets rewritten each round, but one record is copied word for word into each subsequent round and into the assembly of the final proof. Because of this, the judge, the sub-agent that plans the rounds, is told to limit every entry in it to a single sentence. That record is the claims ledger.